Tool calls requested by the model can be checked by an organization's Inference hooks endpoint before they run, with its verdict handled the same way as a prompt's. This check is on by default for configurations created after the setting became available. An older configuration with nothing saved for it, or an organization that does not yet have the setting, gets no tool call validation and shows null. The Claude Compliance API reports the state in `validate_tool_calls`, a field of the `inference_hooks_config_updated` activity listed by `GET /v1/compliance/activities`.